The podcast-transcript summarizer that a solo developer ran for two years is shutting down. Forty customers pay for its Claude API usage through their own organizations, and he assumes Anthropic will notify them when he removes the integration.

Those customers are connected through a Linked billing app, part of Claude Platform OAuth (in beta), which lets his product bill requests to a customer's linked organization. Anthropic sends customers no email when such an app is deleted, so the announcement is his job, and it should go out first.

The order matters because deletion is permanent. It unlinks all forty customers. Any request that bills one of them is refused, every OAuth token is revoked, and the client ID no longer works. He can't undo any of this afterward, so he emails the shutdown date to his customers and deletes the app only once that date arrives.